A novelist's editing assistant works through a manuscript chapter by chapter in one long session, checking in with a stronger model after each chapter. Its developer notices that the check after chapter thirty reads far more input than the check after chapter two, though the question is about the same size.

The growth comes from how Claude Managed Agents (beta) builds a consultation with the advisor, the model that the primary thread turns to for guidance. The platform composes the input and sends the advisor the primary thread's conversation so far. Thirty chapters of history go along with the late consultation, so it uses more input tokens, billed at the advisor model's rates.

The agent determines when to consult, and its system prompt can guide that choice, for example by asking for advice on major structural decisions rather than after every chapter.